The Equity Research Tear Sheet is a document format defined in `references/equity-research.md` of the tear-sheet skill, which belongs to the S&P Global partner-built plugin in the GitHub repository anthropics/financial-services. The reference file describes it as a dense snapshot for buy-side or sell-side analysts who are evaluating an investment. Its emphasis falls on four things: valuation, forward estimates, financial trajectory and analyst consensus. The file states the governing rule in one line: "Everything supports or challenges an investment thesis."